**Grant claims: expiry limit and unknown fields**

The claims of a workload authorization grant, the JWT that identifies a Claude Managed Agents agent to your authorization server, come with two general rules. First, a grant expires no later than 45 seconds after it's issued. In this sample, `exp` is exactly 45 seconds after `iat`:

```json
{
  "iat": 1796745600,
  "exp": 1796745645
}
```

Second, a server verifying the grant should ignore claims it doesn't recognize. Grants are in beta and available by request.